Only one model has fast mode in both the Messages API and Managed Agents on Claude Models on Google Cloud (Anthropic managed). Claude Fable 5.2 and Claude Mythos 5.2 have it in Messages API requests, but not in Managed Agents on this platform. The model that covers both is Claude Opus 5.5, and its Messages requests stay simple: leave out the `fast-mode-2026-02-01` beta flag and set `speed: "fast"`.